Endpoint ports mapped incorrectly per module, an OAuth redirect or state that does not match, scopes that do not match the endpoint calls being made, and event payloads that drift across versions are four ways a Rivet-based Zoom backend can go wrong. All four appear under "Key Risks" in the Rivet Event-Driven API Orchestrator guide, which belongs to the Zoom plugin for Claude in the anthropics/knowledge-work-plugins GitHub repository.